For busy professionals, Anthropic offers an app in which Claude makes the first move: it "comes to you first as a proactive agent." Anthropic introduces the app with the line "Work has a new rhythm" and labels it "Your Proactive Agent for Work." The product, which appears under both Product updates and Knowledge work on the Claude Resources page, is named Claude Duet.